To tell which answer belongs to which question, a Model Context Protocol (MCP) server picks a string key for every request it sends to the client, such as `"capital_of_france"`, and the client reuses that exact key for its reply. In SEP-2322 (Multi Round-Trip Requests, created 2026-02-03), the server's keyed requests go in `inputRequests` and the client's matching replies go in `inputResponses`. That Final proposal records the accepted design, and the current specification holds the authoritative rules.